**Q: I wrap every Claude API call in try/except, so I assumed any request blocked for safety reasons would land in my error handler. Is that enough?**

No, that handler will miss classifier refusals. Some Claude models have safety classifiers that can decline a request, and the Claude API returns such a decline as a normal response. It is not an error, so error-handling code has nothing to catch. Your application needs to look at the response it received before treating it as a completed answer. The behavior applies to some models and not all of them, so a code path that never saw a classifier refusal on one model may meet one after you switch to another.